**Fixed defaults for malformed review fields**

An empty payload reads as the verdict `concerns`, and a `findings` value that is a string produces no ids at all. Those are the defaults in the Claude Cookbook's scheduled repository reviewer, which runs on the Claude Agent SDK for Python. They apply to the two fields the code acts on, even though the reply was validated against the review schema before it arrived. `concerns` is the fallback because it is the state that draws attention. The functions supplying these defaults are `verdict_of` and `finding_ids`, exercised here on malformed input:

```python
print("fallbacks:", verdict_of({}), finding_ids({"findings": "not-a-list"}))
# fallbacks: concerns []
```